# Decision guide: which route to take in anthropics/anthropic-sdk-csharp

The GitHub repository anthropics/anthropic-sdk-csharp holds the Anthropic SDK for C#, a library for calling the Claude API from C# applications. Its CONTRIBUTING.md covers several situations, and the right action depends on what the contributor wants to do.

**When the documentation needs a correction,** the step is to open an issue that suggests the change. The SDK's documentation is published at platform.claude.com/docs/en/api/sdks/csharp.

**When the question is whether the code generator will touch a file,** the file's location matters. The generator is the program that produces most of the SDK's code, and it will never modify anything inside the `examples/` directory. That is the only directory for which CONTRIBUTING.md gives this guarantee.

**When another project should use a local copy of the library,** a directory reference connects the two. The developer substitutes the real location of the repository for the placeholder `/path/to/sdk` in this command:

```sh
$ dotnet add reference /path/to/sdk/src/Anthropic
```

**When the code's layout needs tidying,** the formatting script does the work:

```sh
$ ./scripts/format
```

**When the code should be checked by the linter,** a tool that inspects code for problems, a separate script applies:

```sh
$ ./scripts/lint
```

Formatting and linting are listed together in CONTRIBUTING.md, with `./scripts/format` shown first and `./scripts/lint` second.